**The tie rule for hill-climbing rounds**

The tie rule in `/claude-api hillclimb` picks between two rounds that reach the same eval score, and it favors the later one. A round is one pass of reading failures, changing the Claude-powered app and running the fixed eval again. If round 2 and round 3 tie, for example, round 3 is the preferred variant.